Sessions are not isolated from one another in the Cloudflare Containers demo of anthropics/claude-quickstarts; what the containers shield is Cloudflare's hosts. Choose this variant only if all sessions in the environment trust each other. The reason is a shared credential that can claim any session's work in the environment and that an agent can read by running arbitrary bash. Since the container's entrypoint, `ant beta:worker run`, lacks a per-session credential, the Worker hands each container that shared credential: the environment key.